Fatima builds a real-estate widget in which each listing card has a button leading to the full page on her company's site. When she clicks it during testing, a dialog asks her to confirm before the link opens, and she wants to remove that extra step.

The directory checklist in the `build-mcp-app` skill, from the `mcp-server-dev` plugin in anthropics/claude-plugins-official, covers this under external links, one of its hard review criteria for the Claude connector directory. A widget in an MCP app must open external links with `app.openLink`. Each origin that the widget links to must also be declared in the connector's *Allowed link URIs* setting, which lets the link skip the confirm modal. The checklist's example of an origin is `https://api.example.com`. Fatima uses `app.openLink` and adds her site's origin to that setting.